A mobile developer making a voice-notes app wants to call Zoom's transcription service directly, without creating a batch job. She scans the Zoom AI Services API for an endpoint that works that way and finds exactly one.

In the AI Services reference of the Zoom plugin, a partner-built Claude plugin in Anthropic's knowledge-work-plugins repository, `POST /aiservices/scribe/transcribe` is labeled "Scribe (Synchronous)" and has the operation ID `createFastAsr`. The other five Scribe operations all live under `/aiservices/scribe/jobs` and deal with batch jobs: submitting, listing, checking status, canceling and listing files. Her request goes to:

```
POST https://api.zoom.us/v2/aiservices/scribe/transcribe
```

For advice on which mode suits her app, the reference points to the plugin's `scribe` skill.